**`message.content` isn't a string. How do I get plain text out of a Claude Managed Agents reply with the Rust SDK?**

In the Managed Agents (beta) event stream, what the agent says arrives as an `AgentMessage` event, and its `content` is a collection of blocks. Loop over the blocks, keep those that match the `Text` variant of `BetaManagedAgentsAgentMessageContentBlock`, and read the `text` field of each:

```rust
use anthropic::types::beta::sessions::events::{
    BetaManagedAgentsAgentMessageContentBlock as Block,
    BetaManagedAgentsStreamSessionEvents as Event,
};

// inside `match event { ... }`
Event::AgentMessage(message) => {
    for block in message.content {
        if let Block::Text(block) = block {
            println!("{}", block.text);
        }
    }
}
```

The `if let` passes over any block that isn't text, so only the agent's words are printed.